**I'm writing my first custom Agent Skill. What belongs in the main part of `SKILL.md`, and how much context does it take?**

Put procedural knowledge there: the workflows, best practices and guidance that tell Claude how to carry out the task. Agent Skills load in levels, and the main body of `SKILL.md` is Level 2, the instructions level. It is separate from Level 1, the `name` and `description` in the YAML frontmatter that Claude always has from startup. The Level 2 body loads only once the Skill is triggered, meaning a request matches its description. Its token cost at that point is under 5k tokens.